send-for-signature is a skill in the Paperform plugin for Claude that works with Papersign documents. It prepares a Papersign document from a template and sends it for e-signature only after explicit confirmation. The requests it is meant for include "send this for signature" and "get this contract signed".